Having inherited a repository from a departed teammate, Yusuf opens the workflow file that makes Claude answer pull request comments. The line that names the action ends in `@beta`, and he wonders whether to leave it.

He should update it. Workflows that still reference `anthropics/claude-code-action@beta` should move to v1 of the Claude Code GitHub Action, the action that runs Claude Code inside GitHub workflows. The upgrade begins in the `uses` line:

```yaml
# before
uses: anthropics/claude-code-action@beta
# after
uses: anthropics/claude-code-action@v1
```

That edit is only the first of four steps. Yusuf then removes the `mode` input, replaces `direct_prompt` with `prompt`, and moves CLI options such as `max_turns` and `model` into `claude_args`, where `custom_instructions` becomes `--append-system-prompt`.